To cap how much text the model generates for one request in a Message Batch, a developer sets a token ceiling in that request's `params`, the object holding its Messages API creation parameters. A response can end earlier than the ceiling, and the largest ceiling permitted varies from one model to another. On the Claude API's beta `POST /v1/messages/batches` endpoint, that ceiling is the `max_tokens` parameter.